**Stopping the agentic loop after tools run**

To halt Claude Code's agentic loop once tools have run, before the model is called again, exit with code 2 from a `PostToolBatch` hook. If the aim is only to pass feedback to Claude about a finished tool call, write it to stderr and exit 2 from `PostToolUse`, or from `PostToolUseFailure` for a tool that failed. Neither of those two blocks, since the tool's outcome is already settled.